**Worked example: auditing the CAs on a Claude Enterprise MCP tunnel**

A team runs one MCP tunnel through four installs of the tunnel stack: two Helm installs that share a cluster, a Docker Compose host that is currently stopped, and a second host that was added to it. Setup for the newest install has just passed, using a setup token, the credential whose holder can add or revoke a certificate authority (CA) on the tunnel until revocation or expiry. Running installs don't need that token, so an Owner revokes it right away.

Revocation leaves behind any CA that the token added, so the team continues with an audit.

*Collecting fingerprints.* Every install counts, whether stopped or sharing infrastructure. The two Helm installs are each checked with their own name and cluster context. The Docker Compose installs, including the stopped one, are checked from their own deployment directories. The added host uses its first host's CA, so those two account for a single CA.

*Comparing.* The Owner sets the fingerprints against **Certificates** on the tunnel's page. The team routes traffic through an HTTP forward proxy, but that proxy's CA isn't expected among these certificates. One listed CA matches nothing, and nobody recognizes it.

*Resolving the unknown CA.* The team works with the Owner through the procedure for revoking an unused certificate. Its first check rules out an old CA that an install still serves. Here the check explains nothing, so the team also follows the response for a compromised MCP tunnel. That response applies even if the Owner has already revoked the CA.